A volunteer who keeps a networking library alive in her spare evenings heard at a meetup that Anthropic had started offering security scanning to projects like hers. She wanted to know whether it was real, whether it had launched yet, and whether it would be forced on her repository.

The service is OSS Scanner. On Oct 8, 2026, Anthropic announced in the Claude changelog that it was available for open-source projects. It is aimed at open-source maintainers, and it is opt-in, so a project takes part by choosing to join. Her library would need to be eligible, which is decided case by case, and a core maintainer would need to enroll it with a pull request to the OSS Scanner repository on GitHub.